**Four mistaken beliefs about the async tools sample client**

The Claude Managed Agents async tools tutorial (beta, header `managed-agents-2026-04-01`) builds a Python program for a release agent on `claude-opus-5-6`. The program runs a custom tool, `deploy`, in the background and asks for a release note while it runs. Each belief below is followed by what actually holds.

**"The program quits the first time the session goes idle."** It checks the stop reason on each `session.status_idle` event. When the reason is `requires_action`, a call is waiting on the client, so the program keeps reading the stream and never finishes on that value. It prints `Session idle:` with the reason only for other values. If that line shows something besides `end_turn`, a different stop reason left the session idle.

**"Every run prints both the draft and the deploy result."** The agent's messages usually hold both. That describes the common case and is no guarantee for a particular run.

**"The client needs new event handling to make the draft come first."** A timing change gives the draft room to arrive. The function `run_deploy` is a stand-in for real deployment code, and it begins with a sleep. Change that line as shown, then run the program again with a new session:

```python
time.sleep(60)
```

**"It is ready to paste into an application."** The program covers a narrow case, with one `deploy` call, no budget, and no other call waiting on the client. Your own code has to take the place of the stand-in, and failures need handling. Because the program ignores each call's permission outcome, use it only with tools on `always_allow`, which is the default for a custom tool that you create through the API.